**Q: Our provisioning script reruns every step on each deploy. Will it keep creating new Claude Platform MCP tunnels each time it hits the setup step?**

It won't. MCP tunnels on Claude Platform are in research preview. In the Docker Compose install with programmatic access, the provisioning step is:

```bash
docker compose run --rm setup
```

That runs `setup init`, which is idempotent over the `data/` directory. On a repeat run it finds the tunnel ID and the certificate authority (CA) saved there earlier and reuses both, so no second tunnel is ever created. This depends on what `data/` holds. If the directory is empty, or `TUNNEL_ID` has changed, setup generates and registers a new CA, so make sure your script leaves `data/` in place between deploys.